Imagine a customer who applied directly to Anthropic, finished onboarding, and has been using Enterprise Frontier Safeguards (EFS) through a platform on Claude Platform. A later check of the user profile shows that one feature is no longer `active`. The platform can't keep using EFS for this customer, and the way to end EFS is to move the traffic. Catching the change requires continued checks of three features: `storage`, `cmek` and `human_review_exemption`.